**Tracing a Slack channel's setting to its level**

A value that governs Claude in one Slack channel was not necessarily set on that channel. It may have been set on the channel's workspace, or it may be one of the organization-wide values configured in claude.ai, known as Slack defaults. Confirming that Claude obeys policy therefore takes both the merged settings and the origin of each one. Claude Enterprise organizations get both from the Claude Tag API, a beta API that merges the three levels and labels where every value originates.